A genealogy service wants an agent that carries a family-history assignment forward on its own. The developer has built chat features with the Claude Messages API before, so he starts listing every tool he expects to define and planning the code that passes calls and results back and forth.

Claude Managed Agents offers another starting point. It provides a built-in toolset that Claude uses autonomously within a session, so the agent starts out with tools that the developer didn't have to assemble.

The service also has its own archive lookup, a custom tool that no built-in toolset would include. Claude Managed Agents supports custom tools and has its own way of adding them. The developer should follow that Managed Agents method for the archive lookup and shouldn't assume that his Messages API tool setup carries over unchanged.